Sofia, a release manager at a fintech startup on Claude Enterprise, pushed a plugin change to Git. She wants to know when Claude last tried to pull from the repository and which commit it read.

List Plugin Marketplaces in the Claude API (`GET /v1/organizations/plugin_marketplaces`) reports both for each plugin marketplace:

```json
"created_at": "2026-03-14T09:26:53.589793Z",
"last_sync_ended_at": "2026-03-14T09:26:53.589793Z",
"last_sync_read_sha": "9fceb02d0ae598e95dc970b74767f19372d61af8"
```

`created_at` and `last_sync_ended_at` are RFC 3339 date-time strings, and `last_sync_read_sha` is a Git commit SHA. The SHA shows what was read, whether or not the content was accepted, so Sofia also checks `sync_status`. Both `last_sync_ended_at` and `last_sync_read_sha` are null for a marketplace not synchronized from a repository, and the SHA is also null until an attempt first reads the repository. The Plugins API is Claude Enterprise only, excluding Claude Platform (Claude Console) organizations and organizations with HIPAA readiness enabled.